Administrators had nothing to set up for their organization to take part in Anthropic's offer of $1,000 in usage credits per eligible new Claude Code or Claude Cowork user on usage-based Claude Enterprise plans. Enrollment happened automatically at the organization level. This applied to the promotion dated June 2 to July 2, 2026, named Claude Enterprise per-seat activation credits.